The launch-your-agent skill, Anthropic's Claude Code skill for building on Claude Managed Agents, handles only two boundaries in the first version (v0) of an agent: the iteration bound and behavioral never-dos. Any other boundary concern a founder raises counts as hardening, not v0 work. The skill captures each such concern under Next directions, its plan for later versions, together with the exact mechanism, so the founder can apply it after the session ends.